A startup that signs in with Google Workspace wants different Claude apps gateway policies for its contractors and its staff. Amara, the only ops engineer, has been keeping a hand-made list of people because no group information ever arrives at sign-in.

That absence is expected: Google's id_token, the identity token returned at sign-in, carries no groups claim. The optional `google_groups` block under `oidc` in `gateway.yaml` fills the gap by looking up the signed-in user's groups through the Google Workspace Admin SDK Directory API. It needs a service-account key file in `service_account_json_path` and an administrator in `admin_email`.

Each user's group email addresses then become their groups claim. As a result, `allowed_groups` and `managed.policies.match.groups` match on group emails, so Amara lists addresses:

```yaml
oidc:
  allowed_groups: [staff@example.com, contractors@example.com]
```